The agent endpoints of the Claude Managed Agents API cover five operations on agents, the versioned configurations that sessions run from.

| Operation | Request |
|---|---|
| Create | `POST /v1/agents` |
| List | `GET /v1/agents` |
| Get | `GET /v1/agents/{id}` |
| Update | `POST /v1/agents/{id}` |
| Archive | `POST /v1/agents/{id}/archive` |

All three write operations use `POST`, update included. Archive is permanent, since it has no unarchive counterpart, and agents have no `delete`.